**Q: I set `workdir="/workspace"` on my self-hosted worker, so the `bash` tool is sandboxed to that folder, right? Also, why can't my commands see my `ANTHROPIC_*` variables?**

The workdir confines only the file tools. In the Anthropic Python SDK's agent toolset (`beta_agent_toolset_20260401`), `bash` runs unrestricted commands on the host. Run the worker for your managed agent's self-hosted environment, `client.beta.environments.work.worker(...)`, inside a container or another isolation boundary that you control.

The missing variables are expected behavior: `bash` does not inherit the runner's `ANTHROPIC_*` variables. To set the environment that `bash` runs with, pass `AgentToolContext(env=...)`. `AgentToolContext` is the workdir and skills context in `anthropic.lib.tools.agent_toolset`.